A lawyer who wants to check an AI rule against current practice can identify the rule by naming it, by pasting its text, or by attaching a document. These are the three inputs listed in the argument hint, `[regulation name, or paste regulatory text, or attach a document]`, of the reg-gap-analysis skill, part of the ai-governance-legal plugin in Anthropic's anthropics/claude-for-legal repository. To look at the high-risk provisions of the EU AI Act, for instance, the command is:

```
/ai-governance-legal:reg-gap-analysis "EU AI Act high-risk provisions"
```